**"Say how you want the answer" and output styles in Claude Code**

"Say how you want the answer" is a Claude Code prompting pattern in which the prompt names the format, length, or audience, so the explanation suits the way you will use it. This example specifies a format:

```text
explain how the payment retry logic works as an HTML page with a diagram, then open it in my browser
```

When one format should be the default for every response, set an output style in Claude Code.